First-time contributors send their pull requests from forks, and that creates a gap for anyone who copies a review workflow aimed at those contributors. The "Review PRs from External Contributors" example for Claude Code Action, left unchanged, will not start Claude on a fork pull request. Its guide, `docs/solutions.md` in the anthropics/claude-code-action repository, states this limit directly and advises reading the action's Security documentation first, before fork pull requests are allowed.